The link-review command in the anthropics/claude-cookbooks repository (`.claude/commands/link-review.md`) includes a Best Practices check among its link quality checks, and it names three practices. The first is "Links should use HTTPS where possible." The second is "Internal links should use relative paths." The third is "External links should be to stable, reputable sources." Claude checks the links in the specified changed files against these three points.